Recruiters at a staffing firm do all their work in Chrome, and they want Claude to act there during Cowork tasks rather than in a separate window. Their owner, on an Enterprise plan, opens the admin settings and isn't sure where to look.

The feature is Claude in Chrome, which lets Claude open websites in members' own Chrome browser. On Team and Enterprise plans, an owner goes to **Organization settings > Capabilities** and looks for **Browser access**. If that entry isn't shown, the owner selects **Claude in Chrome** in the settings menu instead. Enabling it on the admin side is only half of the job, since each recruiter also needs the extension installed. The Claude in Chrome admin controls article explains how to deploy it.